Tomás maintains a Windows app for a virtual book club and needs its attendee list to stay current as readers arrive, depart, rename themselves or take over as host.

The Zoom Video SDK for Windows covers this with five user callbacks in `IZoomVideoSDKDelegate`, its C++ event interface, and their parameters differ. As documented in the Zoom plugin of Anthropic's knowledge-work-plugins repository, `onUserJoin` and `onUserLeave` receive the user helper and a list of users, so Tomás handles a list rather than one person. `onUserHostChanged` receives the helper and a single user. `onUserManagerChanged` and `onUserNameChanged` receive only a user, with no helper.

```cpp
virtual void onUserJoin(IZoomVideoSDKUserHelper* pUserHelper,
                       IVideoSDKVector<IZoomVideoSDKUser*>* userList) = 0;
virtual void onUserLeave(IZoomVideoSDKUserHelper* pUserHelper,
                        IVideoSDKVector<IZoomVideoSDKUser*>* userList) = 0;
virtual void onUserHostChanged(IZoomVideoSDKUserHelper* pUserHelper,
                              IZoomVideoSDKUser* pUser) = 0;
virtual void onUserManagerChanged(IZoomVideoSDKUser* pUser) = 0;
virtual void onUserNameChanged(IZoomVideoSDKUser* pUser) = 0;
```